Marcus, a paralegal, opens Claude Desktop on his work laptop and sees a dialog titled **Apply settings from your organization?** He leaves it unanswered and files a ticket saying that none of the firm's connectors or models have shown up.

The dialog explains the ticket. His firm runs a bootstrap server, an HTTPS endpoint that returns each user's configuration, and this prompt means the complete response is on hold until Marcus consents. Nothing from it has been applied so far, not even in part, so the technician has no dropped keys to hunt for yet. Marcus needs to give consent in the dialog.

An administrator who wants to skip the prompt can use `trustBootstrapDelivery` (since version 1.26832.0), set in an MDM profile or the local configuration file.